Marisol maintains the booking site for a chain of climbing gyms. She uses Claude in a browser every day to draft emails, and now her manager wants Claude inside the site itself. She has never built anything with a language model and wonders where to begin.

Claude Platform 101, a Claude Academy course, fits her starting point. It runs about 1.5 hours, includes one quiz, and teaches developers to build on the Claude Platform from the ground up, whether they have made a few API calls or have only used a chat window. No prior experience with agents or LLMs is needed, and each lesson builds on the one before.

Marisol does need comfort reading and writing code in at least one language, basic command-line familiarity, a Claude Console account and an API key from platform.claude.com, with credit checked on the Console's Billing page.